**What users experience on Bedrock Mantle**

Claude Desktop on 3P (third-party inference) with Amazon Bedrock Mantle, Amazon Bedrock's Anthropic-native API surface, shows a welcome screen on first launch, and the user clicks its button to continue. Users are never prompted to sign in. Re-authentication happens only when the administrator rotates the bearer token in the managed profile.